An events company's scheduling bot shows half-finished answers as though they were whole, and a question Claude declined gets sent again with every follow-up. Amara maintains the bot, a Python MCP (Model Context Protocol) client on the Messages API.

Two values of the response's `stop_reason` identify these cases, and the Python client in the MCP client tutorial (2026-07-28 version) treats them differently. With `max_tokens`, the reply was cut off: the client shows the partial text, flags it as incomplete and leaves it out of the conversation. With `refusal`, Claude declined to answer: the client says so and removes the query from the conversation. Below, `history_length` is the message count recorded before the query was added.

```python
if response.stop_reason == "refusal":
    del self.messages[history_length:]
    final_text.append("[The model declined to answer; the query is not kept in history]")
    break

final_text.extend(content.text for content in response.content if content.type == "text")

if response.stop_reason == "max_tokens":
    final_text.append("[Reply cut off at the max_tokens limit]")
    break
```